One queue receives the requests when members ask to publish skills or plugins to their organization's library in Claude, provided the owners have chosen a particular option. That option, found in admin settings on claude.ai, is called Requires review. The other two publishing choices Anthropic offers owners are Open and Off.